Someone who wants to give Claude new skills, MCP connectors, subagents, commands, or hooks in Cowork doesn't have to add each piece one at a time. These components can be bundled into a package and installed in a single step. Such a package may come from a file you upload, from your organization, or from the marketplace. Cowork calls it a plugin.